**Design note: risk detection actions that can't be taken back**

Three operations in risk detection for self-hosted Claude Managed Agents have effects that a later click does not undo. Operators should treat each as a deliberate step.

**Starting the first check.** Activation happens in the console: select **Risk detection**, click **Turn on risk detection**, uncheck the agents to exclude, and click **Turn on for all agents**. No waiting period follows. The check starts immediately, sends recent session content to your inference provider, and generates calls that are billed to you. Exclusions therefore belong before the final click.

**Letting the system pause an agent.** Automatic pause is enabled on the **Risk detection** page by clicking **More actions**, turning on **Auto-pause**, and confirming. When an agent is paused, all of its running sessions stop, new sessions are blocked, and the sandboxes of all its sessions end. An administrator can click **Resume** on the agent's page, but that does not bring the sandboxes back. Resuming is also no guarantee of continued operation, since the next check can pause the agent again.

**Disabling the feature on the server.** Server-level shutdown means setting `serve: false` under `risk_detection` in the settings file and applying the change:

```yaml
risk_detection:
  serve: false
```

Afterward, the console can't resume paused agents. Any paused agent that should run again must be resumed before this change is applied.